**Q: First time doing this. I'm about to add Docker Compose host number two to our Claude Enterprise MCP tunnel. Where does its TLS certificate come from?**

It comes from the first host, meaning the Docker Compose host that you set up first. That host ran the setup component, unless you use your own server certificate. An added host uses the first host's server certificate and its certificate authority (CA), and you get the certificate there by copying `data/tls.crt` and `data/tls.key` from the first host.

Two things shouldn't happen on the added host: don't run setup there, and don't schedule renewal there. When setup issued the certificate, the first host alone renews it, and you copy each new certificate to the added host.